**Who decides what gets cached in a long agent loop?**

You do, even when the server is holding the conversation. Moving an agent onto message threads (Claude API beta, header `message-threads-2026-08-12`) shrinks its requests but adds no caching. An unmarked request may get a partial read from the cache, so some cache reads can appear anyway. Getting every new turn cached takes a marker on every request, placed as it would be with no thread at all. That marker is the `cache_control` breakpoint of prompt caching.